# The price of a shorter wait: a checklist for Claude API levers

Before approving a latency change on the Claude API, identify what it spends: money, capability, content or a whole answer.

**Is anyone waiting?** If nobody is, stop here. Cost optimization and Batch Processing fit that workload, and latency optimization doesn't.

**Levers that can spend content.** When long visible output dominates the wait, shorten it first with an output shape, structured outputs, and no commentary between tool calls.
- Check that the shape hasn't cut something the task needs.
- In an agent, check later steps, since shorter replies change what happens next.

**Levers that spend capability.** When thinking is most of the output, lower the effort setting, per message where turns differ. No thinking at all is the steepest version of this trade.
- Run the eval, because this is a direct capability trade.
- Look at the typical wait and the slow tail.

**Levers that spend money.**
- Fast mode produces output faster and costs more. It comes after output has been shortened; the alternative at that stage is changing the model.
- A hedged request, a second attempt started at a deadline, addresses variance among tasks. Every task that reaches the deadline adds the cost of that second attempt.

**Levers that can spend an answer.** Limits and signals address tasks that are slow because the work is long. A stop that fires costs an answer.

**Was the cause found first?** When a few tasks are far slower than the rest, diagnose before choosing between limits and hedges. If the cause is a stall, the levers are different again: retry settings, rate-limit headroom, and compaction moved off the user's path.